`--max-items` limits the total number of results that an auto-paginating list command of the Anthropic CLI (`ant`) returns. It differs from `--limit`, which sets only the server page size and leaves the total uncapped. The next command stops at 20 agents. It names `--format json` because `explore`, the TUI that lists open at a terminal when no format is given, ignores `--max-items`.

```sh
ant beta:agents list --max-items 20 --format json
```